# Managed MCP servers in Claude Desktop on 3P

MCP (Model Context Protocol) servers give Claude tools for working with other systems. In Claude Desktop on 3P, an administrator can deploy such a server to users' devices, and it is then called a managed MCP server. It can be remote, reached over HTTP or SSE, or local, using stdio. Each user finds it in the connector list without having to add it, and no user can remove it.

## Which servers qualify

Any MCP server that users' devices can reach over HTTPS can be deployed, whether it is a public service or runs inside the organization. The Claude connector directory at claude.com/connectors is one place to find candidates: entries without the "Made by Anthropic" label are eligible. Entries that carry the label are hosted on Anthropic infrastructure and are available only in standard Claude Desktop, with Microsoft 365 as the single exception.

Three servers are a separate case because they ship inside the app. Microsoft 365, web search, and GitHub are the built-in connectors of Claude Desktop on 3P.

## Where the entry is created

The administrator adds the server in whichever place the organization manages its configuration.

| Place | What to do |
| - | - |
| Enterprise Admin Console | In **Organization settings**, open the **Connectors** page under **Desktop 3P**, and under **Managed MCP servers** click **Add > Blank**. |
| In-app configuration window | Open **Connectors** and click **Add server**. |
| MDM (device management) or a bootstrap server | Add an entry to the `managedMcpServers` key. |